# Multi-select enum types in MCP elicitation (SEP-1330)

Elicitation is the part of the Model Context Protocol (MCP) in which a client displays choices to the user and the answer is returned to the server. SEP-1330, a Standards Track proposal created on 2025-08-11, added schemas that let the user pick several values at once. The proposal has Final status and is preserved as a historical record of the accepted design; later protocol changes are not reflected in it, and the current MCP specification is authoritative.

Elicitation does not support arbitrary JSON types such as arrays and objects, so that clients can display the choices easily. The proposal argued that multiple-selection enumerations are nevertheless easy to implement, and defined two TypeScript types for them:

```typescript
export type UntitledMultiSelectEnumSchema = {
  type: "array";
  title?: string;
  description?: string;
  minItems?: number;
  maxItems?: number;
  items: {
    type: "string";
    enum: string[];
  };
};

export type TitledMultiSelectEnumSchema = {
  type: "array";
  title?: string;
  description?: string;
  minItems?: number;
  maxItems?: number;
  items: {
    oneOf: Array<{
      const: string;
      title: string;
    }>;
  };
};

export type MultiSelectEnumSchema =
  UntitledMultiSelectEnumSchema | TitledMultiSelectEnumSchema;
```

Both types require only `type` and `items`, and they differ only inside `items`. The untitled form lists plain strings with no separate display names. In the titled form each option is an object whose `const` is the enum value and whose `title` is the name shown to the user. One inconsistency is worth remembering: the TypeScript type spells the titled list `oneOf`, while the proposal's JSON example of a titled multi-select writes `anyOf` inside `items`.

At the top of the hierarchy, a single union gathers single-select, multi-select and legacy schemas:

```typescript
export type EnumSchema =
  SingleSelectEnumSchema | MultiSelectEnumSchema | LegacyEnumSchema;
```